Which ID should Go code keep if it plans to take a file off a Claude Managed Agents session (beta) later? The uploaded file's ID is what goes in when attaching, but removal works on the attachment itself. The attachment, called a session resource, comes back from `client.Beta.Sessions.Resources.Add` in the Anthropic Go SDK, and its identifier is `resource.ID`, a string beginning with `sesrsc_`.

```go
// resource came from client.Beta.Sessions.Resources.Add
// pass resource.ID ("sesrsc_01ABC..."), not file.ID
_, err = client.Beta.Sessions.Resources.Delete(ctx, resource.ID, anthropic.BetaSessionResourceDeleteParams{
    SessionID: session.ID,
})
if err != nil {
    panic(err)
}
```